**What do codes like A2, B8 and C4 mean on desk_agent tasks, and how do they feed the notebook's overall numbers?**

They are the `level` of a task in desk_agent, the auto-claims eval behind the Claude Cookbooks latency cookbook, and they grade how much work the task takes. For letters, A1 is a payment or full denial and A2 is a partial denial or total loss. Quotes go from B0 to B8 according to how many of the policy manual's rules apply. Pre-screens go from C0 to C4 according to how many flagged prior claims the repair shop has in the ledger. The notebook's blended figures give each of the three jobs a third of the weight and treat levels equally within a job, so re-weight the per-job results to match your own traffic.